An administrator who wants Claude Code never to register its `claude-cli://` URL handler across an organization, with no way for users to turn it back on, should use managed settings. A person making the same choice for one setup can use `settings.json`. In both places the key is `disableDeepLinkRegistration`, and it applies to `claude-cli://` deep links only.

```json
{
  "disableDeepLinkRegistration": "disable"
}
```